**Claude for M365 data layout on macOS**

The Claude for M365 data store on macOS is split by Office app, because every app runs in a sandbox container of its own. As a result, Excel, Word, PowerPoint, and Outlook always have separate chat histories. Within a container there is one folder per address. Each of those folders holds a LocalStorage SQLite file for that address and an IndexedDB folder containing one SQLite file per database.